**Q: We rotated the signing secret on a Claude Code Security webhook. I assumed that would show up as a webhook update, so should I filter on the "updated" type?**

Secret rotation has its own type. When the HMAC signing secret of a Claude Code Security webhook is rotated, the Compliance API's activity feed records `claude_code_security_webhook_secret_updated`, so filter on that name. The other three types for Claude Code Security outbound webhooks follow the webhook's lifecycle: `claude_code_security_webhook_created` when one is created, `claude_code_security_webhook_updated` when one is updated, and `claude_code_security_webhook_deleted` when one is deleted. This request returns the rotations:

```
GET /v1/compliance/activities?activity_types[]=claude_code_security_webhook_secret_updated
```

Add the other three names as further `activity_types[]` values to see the full webhook history.